One poor direction is enough to raise a warning in the Zoom plugin's Windows Meeting SDK quality example, and video and audio are judged separately. The message "[!] Video quality issues detected" appears when sent or received video is poor, and "[!] Audio quality issues detected" appears when sent or received audio is. Poor means a `ConnectionQuality` enum value that satisfies `<= Conn_Quality_Bad`. These two checks end the `CheckQuality()` method of the `QualityMonitor` class. The audio one reads as follows.

```cpp
if (audioSend <= Conn_Quality_Bad || audioRecv <= Conn_Quality_Bad) {
    std::cout << "[!] Audio quality issues detected" << std::endl;
}
```